**Expectations for latency levers: direction, not size**

An expectation attached to a Claude API latency lever tells you the direction of its effect, such as whether time to first token should fall. It does not tell you the size. How many seconds a lever saves depends on five things: the model, the workload, traffic load, time of day and the network. A statement that a lever shortens the wait is therefore a prediction about which way the timing moves, with no number of seconds attached.